Editors at a recipe website see long silences while an agent recalculates nutrition labels for the whole archive. The developer suspects a bug in the code that displays the agent's words, yet finds nothing wrong.

The gap can come from how async tools work in Claude Managed Agents (beta, header `managed-agents-2026-04-01`). Text that the agent writes in the same response as a script or a wait might have no `agent.message` event. The same is true of a reply to a user message: if the agent starts a script or a wait in that response, the reply might never arrive as an event.

While scripts are open, the site can send a `user.message` that asks for a report, such as "How many recipes are finished?" Doing so makes a report more likely but doesn't guarantee one.